**Context rot**

Context rot is the decline in a language model's ability to accurately recall information from its context window as the number of tokens in that window grows. Studies using needle-in-a-haystack style benchmarks uncovered the effect. It matters to anyone building long-running agents on Claude Platform, because the hard context limit is not the only concern: an agent can already be getting less out of each token before it reaches that limit. The Claude Cookbook on context engineering (published March 20, 2026) describes context rot when it introduces compaction, tool-result clearing and memory.